`/security-review`, the Claude Code command for ad-hoc security analysis, takes two steps to start using. First, update Claude Code to the latest version. Then run the command in the project directory:

```
/security-review
```

Users can also customize their own version of the command, and Anthropic's documentation describes how to do that.